For ticket work from Claude, four tools are on offer: `createTicket`, `updateTicket`, `fetchTicket` and `fetchTickets`. Agents are covered by a pair, `fetchAgent` and `fetchAgents`, while assets have a single tool, `fetchAssets`. These seven are part of the 24 tools shown on the Claude marketplace listing for the Freshservice plugin, which manages IT service requests, incidents and assets from Claude.